**Tracking QR code transactions from Claude**

Tracking QR code transactions is one of the tasks that a Razorpay merchant can hand to Claude, and five tool names refer to QR codes. They are `fetch_qr_code`, `fetch_all_qr_codes`, `fetch_qr_codes_by_customer_id`, `fetch_qr_codes_by_payment_id` and `fetch_payments_for_qr_code`. This group of five sits among the 24 tools of the Razorpay plugin, listed in the Claude marketplace on claude.com.